**How the Default environment gets created in Claude Code**

**Default** is the cloud environment that Claude Code onboarding sets up for a user who has no environment yet. The exception is an organization that has turned off personal environments. In CLI flows, Claude Code tries to create **Default**, for example after `/web-setup` sends the user's token. With web onboarding on Pro, Max, and Ultra plans, the user gets **Default** automatically.